A developer calls Claude on Amazon Bedrock and wants an external server to approve each prompt before inference. Another wants the same on Google Cloud, and a third uses API access through a Claude Platform organization. None of them can get it from Anthropic's allow-or-deny feature for Claude Enterprise organizations, Inference hooks. It is unavailable on both cloud providers, and Claude Platform organizations are out of its scope.